The Code tab is the part of the Claude Desktop app that holds Claude Code. Claude Desktop is a single application that contains more than this one tab: it also offers chat, and it offers Cowork, which handles longer agentic work. Someone who has Claude Desktop installed and wants Claude Code opens the Code tab within that same app.